A robotics lab runs its agents on its own machines instead of Anthropic's cloud sandbox. The research engineer wants the agent to remember calibration notes between runs, but after starting the command-line worker she finds no notes directory.

Claude Managed Agents sessions on a self-hosted environment can attach memory stores, the collections of text documents that survive across sessions. In fact, memory stores are the only resource type those sessions accept. The choice of worker decides whether they appear: the `ant beta:worker` CLI worker does not mount them. The SDK worker, available for Python, TypeScript and Go, downloads each store to its `mount_path` and syncs changes back on an interval. She needs to switch to the SDK worker.

A further condition applies: memory stores on self-hosted environments are not available on Claude Platform on AWS.